The Gate 2 approval picker in the QuickDesign skill (anthropics/claude-plugins-community) appears after Claude generates and shows a banana edit, the Nano Banana image intended as a Seedance reference-to-video (R2V) input. Costs are in credits (cr):

```
question: "Use this banana edit as the Seg 2 reference?"
header:   "Approve"
options:
  1. label: "Looks good — proceed (Recommended)"
     description: "Run Seedance R2V with this edit. ~480cr."
  2. label: "Regenerate with tweaks"
     description: "Tell me what to change in the prompt and I'll re-edit. ~12cr per retry."
  3. label: "Cancel this segment"
     description: "Skip the edit and reuse the original source reference instead. 0 extra cost."
```